A robotics lab already owns a scanner that flags sensitive text, and its developer has been running it over copied Claude chats by hand the next morning. By then the model has long since read everything.

Inference hooks move that check ahead of the model. In a Claude Enterprise organization, Anthropic sends each governed conversation transcript to an AI security server that the organization operates and waits for allow or deny. For data loss prevention (DLP), the most common deployment, the server forwards the transcript to the organization's DLP scanner and denies prompts that carry regulated or classified material. A denied request never reaches the model.

The same server can act as a policy engine that enforces the lab's own rules before inference, such as model allowlists, project-scoped restrictions or working-hours controls. It must respond within the verdict timeout, 5 seconds by default.